**Q: I'm new to the StockPilot workshop in anthropics/cwc-workshops. My understanding is that the `supplier-selection` skill is meant for more than choosing a supplier, and should also load when the agent just has to raise a purchase order. Is that right?**

Yes. The description in the skill's front matter reads: "How to rank and pick a supplier for a SKU. Load this whenever a task involves choosing a supplier, comparing quotes, or creating a purchase order." A SKU is a single stocked product, identified by a code such as `SKU-0057`.

Three kinds of task therefore call for the skill: picking a supplier, weighing quotes against each other, and creating a purchase order. The last one fits because the skill's chosen `supplier_id` is the one that goes into the purchase order.